**Limits of the `Bash` matcher for Monitor (Claude Code hooks)**

The `Bash` matcher reaches the Monitor tool only in part. In Claude Code v2.1.314 or later it triggers `PreToolUse` and `PermissionRequest` hooks for shell commands Claude starts with Monitor, with two gaps. A hook with this matcher doesn't run when the Monitor call is a WebSocket watch, and a `PostToolUse` hook with this matcher doesn't run for Monitor.